Pairing `web_search` with `web_fetch` in a Claude Messages API request covers users who name a page or document but give no link. With both tools enabled on a model such as `claude-opus-5-6`, a request to read the README from the anthropics/anthropic-sdk-python repository leads Claude to locate it through web search and then fetch the result. Web fetch can only retrieve URLs that already appeared in the conversation context, and web search results are one allowed source.